Commentators at an esports broadcast rely on a quick-fact helper that requests `speed: "fast"`. Its developer wants a dashboard showing whether answers from a backup model were really fast.

With server-side fallback (beta on the Claude API), the field to log is `usage.speed`. It is the only resolved setting of an attempt that the response reports.

Where the setting is written changes the outcome. When `speed: "fast"` comes from the request and the fallback model doesn't support it, the attempt runs at standard speed. That holds under both `server-side-fallback-2026-07-01` and `server-side-fallback-2026-06-01`. Written on a `fallbacks` entry for a model with no fast mode, the same value is invalid and returns a 400 error:

```json
{ "model": "<model with no fast mode>", "speed": "fast" }
```

Leaving `speed` off such an entry avoids that error.